**No custom headers for `ant` on Anthropic-managed Google Cloud**

Developers who use the `ant` CLI with Claude Models on Google Cloud (Anthropic managed) cannot attach their own HTTP headers to requests. Headers that were configured for the CLI will not be sent on that platform. The reason is that `ant` disregards its custom-header environment variable when working with this offering, and that variable is `ANTHROPIC_CUSTOM_HEADERS`.